While tracing a rounding error through a large accounting codebase, Hana watches her Claude Code conversation fill with search results and file dumps. She has started opening a second terminal for the digging and pasting the conclusions back by hand.

Subagents in Claude Code handle this separation for her. A subagent works in its own context window, so its tool calls, such as the file searches and reads, stay out of the main conversation's context. When it finishes, Claude gets back a summary.

The starting point depends on the kind of subagent. An ordinary subagent starts fresh, without Hana's conversation. A fork starts with a copy of the conversation so far, which suits a search that depends on details she has already explained. Both kinds keep their tool calls out of her context and return a summary.